**Q: MDM route for Claude Desktop with third-party inference: what file do I push, and can two teams get different values from it?**

With the MDM profile delivery model for Claude Desktop on third-party (3P), the standard app plus a managed configuration for third-party inference mode, you deploy the full configuration. It is exported as a `.mobileconfig` or `.reg` profile, or as the Linux configuration file (Claude Desktop on Linux is in beta). The settings live in the profile itself and are identical for every device that profile targets, so one profile can't give two teams different values. Create separate profiles per device group, for example one for engineering devices and one for sales devices. To change a setting later, export and push an updated profile.